**Is the compaction summary an opaque blob?**

*I saw a `signature` in the output and assumed the whole thing is encrypted. I'd like to look at what Claude kept while I debug. Possible?*

You can read it. In on-demand compaction, a beta feature of the Claude API enabled by the `compact-2026-09-04` header, the `compaction` block has the summary as plain readable text in its `content` field. The `signature` field sits next to it:

```json
{
  "type": "compaction",
  "content": "Summary of the conversation: the user is designing the data model for a recipe app. ...",
  "signature": "EuYBCkQY..."
}
```

Print or log the text as much as you like. Being readable doesn't make it editable, though. Future requests must carry the block exactly as the API returned it, with both the text and the signature untouched, so avoid trimming, reformatting or rewriting it along the way.